Whenever Claude stops partway through researching wine regions, a sommelier's pairing app sends "please keep going" as a new user turn. On the Claude API, that nudge comes back as `was found without a corresponding ... block`.

The earlier response ended with `stop_reason` `pause_turn` while a server tool was waiting to run, which shows as a `server_tool_use` or `mcp_tool_use` block with no result block. The added user message is what prevents the tool from running. Delete it, so that the final item in the request is the paused response itself, sent as an `assistant` message. Before applying this fix, read the end of the error: ``but no `<name>` tool was provided`` or `is not available after the last message` means the request stopped defining the tool, and that case takes priority.